"Test writer" is a specialist that a lead agent can roster in a Claude Managed Agents (beta) multiagent session. Its brief has three parts: a module path, the behavior to pin down and the test command. The `system` prompt covers the work, the report and one boundary, which is that non-test code stays untouched. In a Python SDK `client.beta.agents.create` call:

```python
system="Write focused tests for the behavior you are given, run them with the command you are given, and report pass/fail, the relevant output, and the paths of files you added. Do not edit non-test code; if the code under test looks wrong, report that instead.",
```